**Q: Our Go agent compacts its history at a fixed token count and rescales click coordinates from screenshots. Those numbers were tuned on Claude Opus 4.6. Still valid on Claude Fable 5.2?**

Treat them as stale. For code moving from Claude Opus 4.6 or earlier, identical text can take more tokens on Claude Fable 5.2. Count your prompts again, then reconsider both the compaction trigger and the output limit. In the Go SDK that limit is `MaxTokens`, the same spelling as in C#. Java and PHP call it `maxTokens`, and the API field is `max_tokens`.

Screenshots need their own pass. Images come with higher resolution and a higher token cost on Claude Fable 5.2, so budget for that, and update the code that rescales coordinates.